The calibration step for an LLM judge comes before that judge's scores are allowed to steer changes in a Claude Platform eval. An LLM judge is a model that scores another model's outputs. To calibrate it, have a human label a few dozen cases independently, run the judge on those same cases, and report how often the two agree. If agreement on clear-cut cases lands well below about 90%, the judge prompt needs another iteration first.